**Reading the Remote Control session ID from a Claude Code hook**

A hook that needs the ID of the Remote Control session attached to a local Claude Code session can take it from the environment. Two conditions apply: the version is v2.1.199 or later, and the Remote Control connection is active at that time. When both hold, Claude Code puts the ID in `$CLAUDE_CODE_BRIDGE_SESSION_ID`.

```bash
if [ -n "$CLAUDE_CODE_BRIDGE_SESSION_ID" ]; then
  echo "$CLAUDE_CODE_BRIDGE_SESSION_ID"
fi
```